The IT administrator at an architecture practice hears that Claude has become quicker at putting documents into the firm's shared folders. Before telling the designers, he wants to know whether the files now arrive by some different route than before.

The saves still go through the connector's write tools, according to Anthropic's Claude changelog. These are the tools Claude uses to save a file to SharePoint or OneDrive, and faster file saving keeps them in place.

What changed is who provides the contents of the file. When Claude saves to SharePoint and OneDrive, the Claude app can now supply those contents, so Claude doesn't have to type them all out and the save finishes sooner. The administrator can tell his colleagues that the speed comes from skipping that typing. The feature is generally available for eligible organizations on Team and Enterprise plans.